Helping customers turn ideas into apps is the goal one company gives for running Anthropic's Claude models on Vertex AI. Doing so makes its AI agent more powerful, the company's leader said, and makes it easy to connect with other Google Cloud services such as Cloud Run that work behind the scenes. That statement comes from Founder and CEO Amjad Masad, quoted on Anthropic's Claude on Google Cloud page.